Priya builds booking software for a chain of climbing gyms. She likes coding with Claude Code, but it can't reach the outside services her work depends on, so she spends her afternoons pasting information into the terminal by hand. She assumes she needs a separate connector program before anything can be hooked up.

The connecting piece is already there: Claude Code has an MCP client built in. MCP stands for Model Context Protocol, the protocol that lets Claude Code connect to external services and tools through programs called MCP servers. Since the client ships inside Claude Code, Priya's job is to pick or write the servers and register them with `claude mcp add [server-name] [command-to-start-server]`. Each server she connects expands what Claude can do, and her choice of servers customizes the development workflow around how she actually works.